**Asking about logs, metrics, traces and dashboards in conversation**

Logs, metrics, traces, dashboards and more that are held in Datadog can be queried through natural conversation in Claude Code. A user puts the question in ordinary language, and a preconfigured Datadog MCP server provides the access to Datadog. The tool that offers this is the Datadog plugin for Claude Code, which the Claude plugin marketplace on claude.com describes as being in preview.